Someone set on understanding phase separation might follow it into whichever organism or cell type shows it most clearly. That stance fits a researcher with a deep interest in one biological phenomenon, since it permits work in many systems with the most suitable method picked for each. The strategy is labeled "Fix the Question" in the Parameter Fixation Strategy reference, which belongs to the scientific-problem-selection skill of Anthropic's bio-research plugin.